*A colleague handed me an ID starting with `depl_` and said it "does the Monday report." What kind of object is that in Claude Managed Agents, and does it keep one long conversation going?*

That prefix marks a scheduled deployment. A deployment runs an agent on a recurring cron schedule, cron being the standard notation for repeating times such as every Monday morning.

It does not extend a single conversation. Each time the schedule fires, the deployment creates a session, so four Mondays of successful firings give you four sessions. Deployments belong to the Managed Agents beta: raw HTTP calls need `anthropic-beta: managed-agents-2026-04-01`, while the SDK sets that header for you on `client.beta.deployments.*` calls.